Creating pull requests from Claude Managed Agents requires access to the GitHub MCP server, since a mounted repository gives only filesystem and git access. Two linked pieces on the agent declare that server, and a shared name connects them. In Python, the server is described as `{"type": "url", "name": "github", "url": "https://api.githubcopilot.com/mcp/"}`, and its toolset as `{"type": "mcp_toolset", "mcp_server_name": "github"}`. The string `github` is the same in both. The first dictionary goes in the `mcp_servers` list and the second in the `tools` list of `client.beta.agents.create`.